When a repository joins an organization's Claude Code Review configuration, the Compliance API logs the event in the feed returned by `GET /v1/compliance/activities`. From that entry you can tell which GitHub org or user owns the repository (`repo_owner`), what the repository is called (`repo_name`), when reviews will be triggered (`trigger_mode`) and which configuration ID belongs to it (`config_id`). The entry's type is `claude_code_review_repository_added`, and its response object is named `ClaudeCodeReviewRepositoryAdded`.